Someone building on Managed Agents who meets a refused turn won't be able to redeem a token for a cheaper retry on a second Claude model. That turn has to be handled separately, following the Claude Platform guidance titled Refusals and fallback. The token-based discount exists only for requests made through the Messages API, where it goes by the name fallback credit and requires the `fallback-credit-2026-07-01` beta.